**`manifest-outlook.xml` for Claude for Outlook**

`manifest-outlook.xml` is the manifest file for Claude for Outlook in deployments through Amazon Bedrock, Google Cloud Vertex AI, Microsoft Foundry, or an LLM gateway. The setup wizard generates it alongside `manifest.xml`, the file for Excel, PowerPoint, and Word, once it is told that the deployment includes Outlook. The two can't be merged into one file because Microsoft uses a different add-in schema for mail applications. An admin uploads each one as its own custom app in the Microsoft 365 Admin Center.